**Claude Code Action setup guide: two things not to do with keys**

The Claude Code Action setup guide, `docs/setup.md` in anthropics/claude-code-action, closes its authentication best practices with two warnings, each marked with a cross. The first is never to share API keys or tokens in pull requests or issues. The second is to avoid logging workflow variables that might contain keys. The credentials that the guide covers include an Anthropic API key and a Claude Code OAuth token.